**Showing an interactive interface inside a conversation over MCP**

When a Model Context Protocol (MCP) integration needs an interactive HTML interface that appears inline in the conversation, the official extension for the job is MCP Apps. Note that the identifier does not contain the word "apps": it is `io.modelcontextprotocol/ui`. The interface feature is in play only after both client and server have listed support for the extension in their capabilities' `extensions` field.